A nursing student is preparing a seminar presentation on wound care and wants Claude to look through published medical research with her instead of answering from memory. She needs a way to connect Claude to a source of biomedical papers.

The PubMed connector fits this need. It is listed in the Claude marketplace at claude.com/marketplace/plugins/pubmed-connector, where its summary reads "Search biomedical literature from PubMed". The connector gives Claude access to two collections: PubMed's biomedical citations and the full-text archive of PubMed Central.

To set it up, she opens the listing page and selects "Add to Claude", which opens in a new tab. With the connector added, Claude can search PubMed's biomedical literature for her topic.